**Only need a few pages of a PDF as images. Which `pdftoppm` flags?**

Use `-f N` for the first page to convert and `-l N` for the last. `pdftoppm` is the Poppler tool that converts PDF pages to images, and the example DOCX skill in Anthropic's article "How to create Skills" (November 19, 2025) documents both flags: `-f 2` starts from page 2, and `-l 5` stops at page 5. Combined in the skill's own example, they convert only pages 2-5:

```bash
pdftoppm -jpeg -r 150 -f 2 -l 5 document.pdf page
```

The rest of the command asks for JPEG output at 150 DPI, with `page` as the prefix of the output file names.